"The State of Cybersecurity: What Frontier AI Changes for Security Leaders" is a webinar from Anthropic that was scheduled for Nov 5, 2026, from 9:00 to 9:30 AM PT. Anthropic billed the half-hour session as a briefing for CISOs (chief information security officers) and other security leaders. Its subject was twofold: what attackers can now do with AI, and how an organization can adjust its security program to keep up. Riggs Goodman and Brett Andrews, both of Applied AI at Anthropic, were named as the featured speakers.